**Briefing: where oncall chart data comes from and how it is checked**

In the claude-tag-oncall plugin, `references/charts.md` specifies what incident charts look like and what must be verified before they are posted. This briefing covers the two ends of that process.

**Data.** For the ingress/egress graph, which shows traffic in and out at a boundary, the spec "fixes only the picture". The responder's own tools provide the queries. The examples given are the load balancer's logs, the proxy's byte counters, and the quota and flow metrics of the cloud provider.

**Check.** Before anything uploads, Claude is told to perform an adversarial re-derivation. This means working the results out again from the raw rows instead of reading them off the finished chart. The pass checks five things:

- Every headline number is re-derived.
- Every coloured interval or gap maps to a stated problem, and every stated problem maps to a coloured interval or gap.
- The breakdown sums.
- One timezone runs throughout.
- The caption's takeaway is entailed by what the picture shows.

The second check runs in both directions. It catches a colour with no problem behind it, and it also catches a problem named in the text that the picture does not show.

**Reporting the check.** The statement that the pass ran belongs in the message that Claude posts, where the skill's format has room for it. It is never written on the chart itself.